A data engineer's config holds very large whole numbers, and she is tempted to add a safety check while porting the writer to TypeScript. She asks whether that check could change what gets written.

It did in the run1-toml difference report, part of Anthropic's code-migration-kit-with-claude-code repository. For `2**53`, Translation A (rulebook) dispatched on `Number.isInteger` and emitted `9007199254740992`, matching Python toml 0.10.2. Translation B (scratch) gated on `Number.isSafeInteger`, sending the value to `formatFloat`, which emitted `9007199254740992.0`. That silently converted a TOML integer into a TOML float.

The verdict for integers beyond 2^53 was "rulebook right". The rulebook's S2 row says integers beyond MAX_SAFE_INTEGER get a TODO marker and are translated as number, which produced the parity-correct output. The report called B's added `bigint` support harmless scope creep.